**The gotchas section as a record of corrections**

The gotchas section of an Agent Skill, a list of concrete corrections to mistakes an agent makes unless told otherwise, can grow with use. Whenever the agent makes a mistake that the skill author has to correct, the author adds that correction to the list. This is one of the most direct ways to improve a skill iteratively, and it fits the wider Agent Skills practice of refining a skill by running it against real tasks.